Claude Tag's access in a Slack group DM comes from admin configuration. When a group DM includes Claude, it works through the connections that an admin set for the workspace and for the organization, acting with its own service accounts as it uses them. To learn what Claude can reach from a group DM, look at those workspace-level and organization-level connections. Separately, a participant can allow Claude to use the connectors on their own claude.ai account for a task that they ask for.